When a TypeScript request that appends an operator instruction under `role: "system"` gets a 400 saying `role 'system' is not supported on this model`, the thing to check is the `model` value. Hunting for a missing beta header is a dead end, because the Claude API requires none for this feature. Mid-conversation system messages are gated by model, and on a model that supports them they are sent through the regular `client.messages.create` of the TypeScript SDK.